X Ads by Markifact, a plugin in the Claude marketplace, relies on Markifact's X Ads (Twitter Ads) MCP to build advertising on X. According to its listing, the MCP builds campaigns and ad groups, along with ads in four formats: text, image, video and carousel. The listing also says that every change waits for the user's approval.